The `<name>` part of a Claude Code plugin id, written `<name>@<origin>`, comes from a different place depending on the origin. For `@inline` plugins, which load for a single session, and `@skills-dir` plugins, which are saved under a skills directory, it is the `name` in the plugin's manifest. For a plugin installed from a marketplace, it is the entry name in `marketplace.json`, which can differ from the manifest name.